**Our leadership is cautious about Claude's code execution. How should we roll out network access?**

Anthropic recommends that cautious Team and Enterprise organizations go in phases:

1. Begin with network access off. This is the most secure configuration: Claude still executes code and creates files, but sandbox code can't communicate externally. Connectors and artifacts still can.
2. Enable package managers such as pip and npm, so Claude can install dependencies and build considerably more.
3. Add specific domains to an allowlist as business requirements call for them.

Move forward as your team gains confidence. Claude's code execution and file creation is most powerful with network access enabled, since it can then install new packages, pull in real-time data and interact with web services.